**Permission or output: two ways to answer a Managed Agents tool call**

Granting permission and handing back output are separate replies in Claude Managed Agents, and they spell the call's ID field differently. To return what a custom tool produced, a Python client puts the tool-use event's `id` in `custom_tool_use_id`:

```python
event = {
    "type": "user.custom_tool_result",
    "custom_tool_use_id": call.id,
    "content": [{"type": "text", "text": "42 rows"}],
    "is_error": False,
}
await sessions.events.send(session.id, events=[event])
```

`sessions` here is the async client's `beta.sessions`. To approve or refuse instead, the same `id` goes in `tool_use_id`, next to a `result` of `"allow"` or `"deny"`, and the event type is `user.tool_confirmation`.